Detailed Steps is a section of the standard operating procedure (SOP) template in `/process-doc`, a skill of Anthropic's Operations plugin. Each step has a name and four fields: Who gives the role, When gives the trigger or timing, How gives detailed instructions, and Output states what the step produces.

```markdown
#### Step 1: [Name]
- **Who**: [Role]
- **When**: [Trigger or timing]
- **How**: [Detailed instructions]
- **Output**: [What this step produces]
```